**Q: Programs page in the Claude Console, no Accept terms button on the Enterprise Frontier Safeguards card. Dead end?**

There's a second route. For Claude Models on Google Cloud (Anthropic managed), the usual way to accept the terms for Enterprise Frontier Safeguards (EFS, in beta) is the Programs page at platform.claude.com/settings/programs, where you click **Accept terms** on the **Enterprise Frontier Safeguards** card. When the button is missing, stay on that page, click **Open Verification Portal**, and click **Accept terms** inside the portal.

The Verification Portal can ask you to confirm the program requirements before it lets you accept. Also note that accepting turns on the Compliance API for your organization, and for any other eligible organization linked to your Verification Portal profile.